SSE, short for Server-Sent Events, is one of the transports Claude Code can use to reach a remote MCP (Model Context Protocol) server, and it is deprecated. Where a service offers an HTTP server, use that in place of SSE. HTTP is the recommended option for remote MCP servers and the most widely supported transport for cloud-based services. SSE still matters because some services expose only an SSE endpoint.

```bash
claude mcp add --transport http <name> <url>
```